**Glossary of Go types for Claude Managed Agents**

The entries below describe types from the beta Managed Agents surface of the Anthropic Go SDK. A "union" is a struct whose `Of...` fields are alternative variants, and you set the one you want.

**`anthropic.BetaManagedAgentsModelConfigParams`.** The type of an agent's `Model` field. The model name goes in `ID`, as in `Model: anthropic.BetaManagedAgentsModelConfigParams{ID: "claude-opus-5-6"}`. The field takes this struct, not a bare model string.

**`anthropic.BetaAgentNewParamsToolUnion`.** The element type of an agent's `Tools` slice. Its `OfAgentToolset20260401` variant attaches the agent toolset.

**`anthropic.BetaManagedAgentsAgentToolset20260401Params`.** The toolset itself, configured at two levels. `DefaultConfig`, of type `anthropic.BetaManagedAgentsAgentToolsetDefaultConfigParams`, holds defaults such as the permission policy. `Configs` holds settings for individual tools.

**`anthropic.BetaSessionNewParamsAgentUnion`.** The type of a session's `Agent` field, which names the agent the session runs. The `OfBetaManagedAgentsAgent` variant is the one to use when a specific version is needed. Go SDK 2.16.0 and earlier spell this field `OfBetaManagedAgentsAgents`.

**`anthropic.BetaManagedAgentsAgentParams`.** The struct that the variant above points to. Supplying both `ID` and `Version` fixes the session to exactly that version of the agent:

```go
Agent: anthropic.BetaSessionNewParamsAgentUnion{
    OfBetaManagedAgentsAgent: &anthropic.BetaManagedAgentsAgentParams{
        ID:      agent.ID,
        Version: anthropic.Int(agent.Version),
    },
},
```

**`anthropic.BetaManagedAgentsSessionAsyncToolsParamsUnion`.** The type of the `AsyncTools` field in `anthropic.BetaSessionNewParams`. Setting `OfEnabled: &anthropic.BetaManagedAgentsSessionAsyncToolsEnabledParams{}` switches async tools on at the moment the session is created.